A marketing coordinator at a small agency drafts client material with Claude and finds that the results read like generic copy, with nothing of the client's look or manner of speaking. She wants a way for Claude's output to match each company she works for.

The Claude marketplace lists a plugin aimed at this problem, called Brandfetch, at claude.com/marketplace/plugins/brandfetch. Its tagline is "Make everything Claude creates on-brand," and the listing states its purpose as making everything Claude creates look and sound on-brand. "Look and sound" covers both halves of her complaint: the visual side of a brand and the way it talks. To start using it, she opens the Brandfetch page in the marketplace and selects "Add to Claude," which opens in a new tab.